A team that starts working with the Claude API may look for a step that places them at a particular level of access. No such step is needed. The levels are called usage tiers, and a customer lands in one through automatic assignment, without doing anything. Asking for higher rate limits is a separate matter, handled through a request in the Claude Console once the customer is using at least 50% of their current limits.